**Creating Zoom meetings with Server-to-Server OAuth. Is `me` fine as the user in the URL?**

Don't rely on it. The runtime setup notes in the "Meeting + Webhooks + OAuth Refresh Orchestration" guide, from the partner-built Zoom plugin in anthropics/knowledge-work-plugins, say that Server-to-Server OAuth meeting creation should pass an explicit host `userId` or email instead of relying on `me`. The guide's `createMeeting(tokenBroker, userId, payload)` function follows this pattern by taking the host as an argument and URL-encoding it into the path of its `POST` request:

```ts
`https://api.zoom.us/v2/users/${encodeURIComponent(userId)}/meetings`
```

Supply the host's `userId` or email address as that argument.